# How to Call the Certificate and Token Endpoints of the Claude Tunnels API

The Tunnels API, under `/v1/tunnels` in the Claude API, has four endpoints for a tunnel's certificates and two for its token. In the paths below, `{tunnel_id}` identifies the tunnel and `{certificate_id}` identifies one of its certificates.

1. Add the header `anthropic-beta: mcp-tunnels-2026-06-22` to each request. The Tunnels API is in research preview, requires this header, and may change without a deprecation period.
2. To create a certificate, send `POST /v1/tunnels/{tunnel_id}/certificates`.
3. To list the tunnel's certificates, send `GET` to the same path, `/v1/tunnels/{tunnel_id}/certificates`.
4. To read one certificate, send `GET /v1/tunnels/{tunnel_id}/certificates/{certificate_id}`.
5. To archive a certificate, send `POST /v1/tunnels/{tunnel_id}/certificates/{certificate_id}/archive`.
6. To reveal the tunnel's token, send `POST /v1/tunnels/{tunnel_id}/reveal_token`. The method for Reveal Tunnel Token is `POST`, not `GET`.
7. To rotate the token, send `POST /v1/tunnels/{tunnel_id}/rotate_token`.

Two paths end in `/archive`, and they act on different things. The one in step 5 includes a certificate ID and is Archive Tunnel Certificate. The shorter `POST /v1/tunnels/{tunnel_id}/archive` is Archive Tunnel, which needs the same preview header.

Step 5, written out as its method, path and beta header:

```http
POST /v1/tunnels/{tunnel_id}/certificates/{certificate_id}/archive
anthropic-beta: mcp-tunnels-2026-06-22
```